A medical writer has a folder of animal studies, results from a trial run abroad and a stack of journal articles. He needs to know what belongs in the early pages of the protocol.

Section 2.2 Background of the FDA clinical protocol template (`FDA-Clinical-Protocol-Template.md`, part of the clinical-trial-protocol skill in anthropics/healthcare) lists five items. He should summarize nonclinical in vitro or in vivo findings that have potential clinical significance. Next comes a summary of relevant clinical research and any history of human use or exposure to the study intervention, including use in other countries and clinical pharmacology studies. He should discuss important literature and data, with citations listed in Section 11, References. The applicable clinical, epidemiological or public health context follows, and finally the importance of the trial with any relevant treatment issues or controversies.